Developers who want to see an existing example before writing their own tool for summarizing legal documents with Claude have one available. An example legal summarization implementation is published at https://platform.claude.com/cookbook/capabilities-summarization-guide. That address leads to the Claude Cookbook, and the page found there is known as the summarization recipe.